**Human judgement above the loop**

"The loop keeps running. Human judgement stays above it." These two sentences sum up an argument about AI in software development: with more advanced models and harnesses, an organization can change the whole path from idea to production, rather than code production alone. The argument adds that human judgement remains central to the process in this change, and that the governance and regulation requirements of large enterprise organizations are considered. Louis Claxton makes it in the closing thoughts of "The AI-native SDLC playbook" (August 21, 2026), whose title abbreviates software development lifecycle.